**If I give one Claude Managed Agents session a different tool list, will later sessions on that agent inherit the change? That worries me.**

They won't, provided you use the session-level mechanism. A session's `agent` field has a form named `agent_with_overrides`, which lets that session replace the agent's model, system prompt or tools. The override applies to that single session only, so later sessions get the settings defined on the agent object.

The agent must exist beforehand; in Java you create it with `client.beta().agents().create()`, part of the SDK's beta namespace. `agent_with_overrides` is the name of the form on the `agent` field. For the Java class that expresses it, check the Java SDK repository or the relevant docs page instead of guessing a name.